# Code review: two Bash allow rules in a Claude Code settings file

A teammate proposes two allow rules for `.claude/settings.json`. In Claude Code, a `Bash` allow rule approves matching shell commands without a prompt.

```text
Bash(git * main)
Bash(git -C * status *)
```

**Comment 1: the wildcard sits too early.** In both rules, a `*` comes before a later word that determines which command runs. Claude Code flags this shape with the warning "has a wildcard before the rest of the command". Moving the rules elsewhere won't avoid the check, which covers settings files, managed settings, and values passed to `--allowedTools` or `--settings`.

**Comment 2: the rule approves more than it appears to.** A `*` matches any text, and that includes options inserted at its position. The first rule also approves this command, where `-c` makes git run a program that the command names:

```text
git -c core.fsmonitor=<script> diff main
```

Git options such as `-c` and `--exec-path` can run arbitrary commands, and they would pass with no prompt.

**Comment 3: the warning gives no protection.** Its purpose is to let you narrow a wildcard that is broader than you intended. Claude Code keeps the rule and matches it exactly as written, so the broad approval stays active until someone edits it.

**Requested change.** Put the exact value in place of the early `*` in the first rule, and move every `*` after the subcommand in the second:

```text
Bash(git checkout main)
Bash(git status *)
```

If the team wants more git subcommands allowed, each one gets its own rule.